All outbound traffic at a manufacturer passes through a proxy that decrypts and re-encrypts connections. A network administrator once got git working for hosted Claude Code sessions by switching off certificate checks, and now those git operations are failing again.

The Claude Code 2.1.345 notes (December 10, 2026) listed a breaking self-hosted runner change in effect since 2.1.283. For Anthropic-managed git behind a proxy that inspects TLS, `GIT_SSL_NO_VERIFY` may no longer be enough. The variable to set is `GIT_SSL_CAINFO`, pointing at the proxy's CA (certificate authority) file:

```bash
export GIT_SSL_CAINFO=/path/to/proxy-ca.pem
```

The administrator should obtain the CA file for the proxy, place it on the runner's host, and replace the example path with its real location.